# Plan Review: A Draft Claude Enterprise Rollout

A reviewer marked up five lines from a draft rollout plan for Claude Enterprise.

**"Pick the group structure on day one and adjust it later."** Change this. Structure & Identity is the first decision, but no other decision takes as much work to change afterward. Check the six prerequisites first. Three must-dos block group setup outright, a fourth insures against lockout, and the remaining two can run in parallel.

**"Hold group setup until the naming convention and billing owner are final."** This delay is unnecessary, since these are the two non-blocking items. A naming convention for Claude groups is easy to settle before groups exist, and renaming later just needs a resync. The billing owner is needed for the contract and the spend decisions, and can be identified when the spend decisions arrive.

**"Domain work is complete: verified."** It is half complete. Verification proves ownership of the domain. Claiming is a different step, and it sends everyone signing in with that domain's address into the organization, which brings all future sign-ups under its controls. Add it to the plan, noting that it cannot be reversed.

**"The Primary Owner handles daily admin tickets."** Reassign this work. The Primary Owner holds actions that no other role can perform and should stay out of day-to-day duty. Give each admin the least-powerful role that covers the job.

**"Manage API keys in Organization settings."** Move this task to Claude Console, which holds API keys and developer access. Console runs as a separate organization with its own admin model. Neither Organization settings nor the identity provider governs API access.